**Sending MCP methods to separate Python functions from one Flask route**

To direct `tools/call` and `resources/read` requests to different functions from a single Streamable HTTP endpoint, a Flask app written in Python can inspect the mirrored method header itself inside its `@app.route('/mcp', methods=['POST'])` handler:

```python
method = request.headers.get('Mcp-Method')
if method == 'tools/call':
    return handle_tools_call(request)
elif method == 'resources/read':
    return handle_resources_read(request)
```

Further methods get further branches. This pattern is the manual-dispatch form of header-based routing shown in SEP-2243, a Model Context Protocol proposal created 2026-02-04, now Final and not updated for later protocol changes.